Lazy authentication lets a Claude connector offer some tools of its remote MCP server without the user's account. People can use those open tools right away, and they sign in only when Claude reaches a tool that needs their account. It suits a server that wants to leave some tools open and require sign-in for others, whereas the `none` type alone means a server with no authentication.